On the Enterprise plan, adjusting the retention of Claude's Slack sessions falls to an Owner or to any member holding a custom role in which **Privacy** is set to **Can manage**. That person opens `claude.ai/admin-settings/data-privacy-controls`, the **Data and privacy** page under **Organization settings**, and edits the setting named **Retention period for Claude Tag sessions**.